**Decision guide: does Vibe Prospecting match the job?**

Vibe Prospecting is a plugin in the Claude marketplace that supplies a Claude chat with B2B data, that is, business-to-business information about companies and professionals. The questions below compare a task with what the plugin's listing describes.

**Is the task one of the named uses?** The listing gives four: finding qualified leads, researching prospects, creating personalized outreach and identifying talent. Its short summary also mentions creating lead lists and researching companies. A task of one of these kinds falls within the plugin's stated purpose.

**Should the work stay in the conversation?** The listing says that all four uses are carried out directly within the chat, which suits a user who wants to do the work while talking with Claude.

**Which information is needed?** A search can target any company or any professional. Contact details come as emails and phone numbers. Roles show what positions people hold. Growth signals, tech stack details, business events and website changes round out the named categories, and the listing indicates that more kinds are available without naming them.

**What is claimed about the data?** By the listing's own account, "Vibe Prospecting provides fresh and compliant B2B data through a complete enrichment hub." That sentence is the product's self-description, and it should be read as the listing's claim about freshness, compliance and completeness.

A user who decides to go ahead can follow the "Add to Claude" link on the plugin's marketplace page.